**Q: After a dropped connection to a running Claude Managed Agents session, should I fetch the history or reopen the stream first? And how do I avoid handling an event twice? Ruby SDK.**

A: Reopen the stream first, so it buffers while you page through the history. Put the past event IDs in a `Set`, then tail the live stream, skipping known IDs and recording new ones. Both calls are in the beta namespace.

```ruby
require "set"

stream = client.beta.sessions.events.stream_events(session.id)

seen_event_ids = Set.new
client.beta.sessions.events.list(session.id).auto_paging_each { |past| seen_event_ids << past.id }

stream.each do |event|
  next if seen_event_ids.include?(event.id)
  seen_event_ids << event.id
  # handle the event
end
```

Skipping doesn't settle paused tool calls. An `ask` in the history with no confirmation and no result still needs your `user.tool_confirmation`.